**Q: I've seen both `datasourceFilter` and `datasourcesFilter` in Glean search requests and assumed they're two separate fields, one for a single app and one for several. Is that correct, or is one a typo?**

Your assumption is correct: both are real fields inside `requestOptions` on Glean's `/rest/api/v1/search` endpoint, according to the enterprise-search skill's API reference in anthropics/claude-tag-plugins. A datasource is the source app a document comes from. The singular `datasourceFilter` takes a string and restricts results to one app:

```json
"requestOptions": {"facetBucketSize": 10, "datasourceFilter": "slack"}
```

The plural `datasourcesFilter` takes an array of strings and restricts results to several apps:

```json
"requestOptions": {"facetBucketSize": 10, "datasourcesFilter": ["confluence", "gdrive"]}
```